A DevOps engineer watches his Claude Code session crash and starts drafting a bug report for the Bun project, because the terminal seemed to tell him to. Just before the shell printed `Bus error`, these lines appeared:

```text
panic(main thread): Bus error at address
oh no: Bun has crashed. This indicates a bug in Bun, not your code.
```

The lines are part of a crash report that Claude Code's runtime can print, and the wording can mislead. When Claude Code's executable file became unreadable during the session, for example because it was truncated or was deleted on network storage, the crash comes from the unreadable file and not from a bug in Bun. An unreadable executable is one cause of `Bus error`.

Sometimes the report doesn't appear at all, because the runtime couldn't read the code that prints it either. In both cases he continues by starting a new Claude Code session.